**Worked example: setting up a Claude Tag bundle with the Anthropic TypeScript SDK**

An administrator wants a new Claude Tag bundle with its plugins and repositories set and one credential added. A bundle is the object managed by the beta resource `client.beta.organization.claudeTag.bundles`, and `plugins`, `repositories` and `credentials` are among its sub-resources. In the code, `params` stands for each call's own request parameters and `bundleID` is the bundle's ID.

```ts
const bundles = client.beta.organization.claudeTag.bundles;

const bundle = await bundles.create({ ...params });
const plugins = await bundles.plugins.update(bundleID, { ...params });
const repos = await bundles.repositories.update(bundleID, { ...params });
const credential = await bundles.credentials.create(bundleID, { ...params });
const credentials = await bundles.credentials.list(bundleID, { ...params });
```

The first call posts to /v1/organizations/claude_tag/bundles and returns a `BetaClaudeTagBundle`. The same type comes from `retrieve(bundleID, ...)` and `update(bundleID, ...)`, which are GET and POST on /v1/organizations/claude_tag/bundles/{bundle_id}. To see existing bundles first, `list({ ...params })` returns `BetaClaudeTagBundlesPageCursor`. The `bundles` resource offers no `delete` method.

Next come plugins and repositories, each changed with `update`. Those calls post to /v1/organizations/claude_tag/bundles/{bundle_id}/plugins and /v1/organizations/claude_tag/bundles/{bundle_id}/repositories, returning `BetaClaudeTagBundlePlugins` and `BetaClaudeTagBundleRepositories`. Each of these two resources has exactly one other method, `retrieve(bundleID, { ...params })`, a GET on the same path with the same return type.

Credentials work as a collection instead. `create` posts to /v1/organizations/claude_tag/bundles/{bundle_id}/credentials and returns the new `BetaClaudeTagBundleCredential`. The closing `list` call is a GET on that path, and it returns `BetaClaudeTagBundleCredentialsPageCursor`.